**Q: I'm sorting Anthropic's Claude API tools into two columns, "we run it" and "Anthropic runs it". Which column gets computer use?**

Either one, depending on how you deploy it. Computer use is the Anthropic-provided tool that can be client-side or server-side. Self-host it and it is client-side: you run the environment that Claude takes screenshots of and sends mouse and keyboard commands to. Choose the Anthropic-hosted option and it is server-side.

The other tools each fit a single column. Bash, text editor and memory are client-side, so your own code executes them. Code execution and web search / fetch are server-side and run on Anthropic infrastructure.